**`inferenceProvider` set to `vertex`**

`inferenceProvider` is the Claude Desktop on 3P configuration key that selects the inference provider, and the value `vertex` selects Google Cloud's Agent Platform (formerly Vertex AI). Along with it, the configuration must supply a project (`inferenceVertexProjectId`) and a region (`inferenceVertexRegion`). It must also provide exactly one credential source, such as a service-account key through `inferenceVertexCredentialsFile` or a credential helper through `inferenceCredentialHelper`.